Looking through a team's support address or a colleague's mail with Claude takes three things: a work or school Microsoft account, delegate access to that mailbox in Microsoft 365, and the mailbox's email address written into your request. If you were granted only the inbox and not the entire mailbox, the inbox is what gets searched. Personal Microsoft accounts don't include shared mailboxes. This search is a capability of the Microsoft 365 connector.